**Do hook events exist for subagents, tasks, worktrees or file changes?**

I'm new to the TypeScript Agent SDK and building something with several agents, so I'm curious what's there beyond the basics.

Yes, the `HookEvent` type, the SDK's list of available hook events, includes all of those. For agents and tasks you have `SubagentStart`, `SubagentStop`, `TeammateIdle`, `TaskCreated` and `TaskCompleted`. Elicitation has two events, `Elicitation` and `ElicitationResult`.

A further seven concern configuration and the working environment: `ConfigChange`, `DirectoryAdded`, `WorktreeCreate`, `WorktreeRemove`, `InstructionsLoaded`, `CwdChanged` and `FileChanged`. The input that a callback receives for each is named after the event, so `SubagentStop` pairs with `SubagentStopHookInput` and `FileChanged` with `FileChangedHookInput`.